`demo.py` is the demo for the pull request review crew in claude-quickstarts.

```bash
python demo.py
```

It builds a copy of a small sample shop, `tinyshop/`, with a sample pull request that contains a bug none of its own tests catch. It then runs the crew of Claude agents on that pull request and prints the comment the crew would post. In the authors' test setup, the demo took about 14 minutes and cost $0.68, plus $0.40 for Claude Code's own classifier.